**Which organization field should I store?**

*Our integration has keyed Claude Compliance API project records on `organization_id` for a while. I notice there's also `organization_uuid`. Are they interchangeable, or is one preferred?*

Prefer `organization_uuid`, because `organization_id` is deprecated. Both appear in the response from `GET /v1/compliance/apps/projects/{project_id}`, but their formats differ. `organization_uuid` is the UUID of the organization that the project belongs to, while `organization_id` is the organization's tagged ID:

```json
"organization_id": "org_015eofRkKpogX7uDKUyvBTph",
"organization_uuid": "a1b2c3d4-e5f6-4789-a012-3456789abcde"
```

Since the two values look different, records you have keyed on the tagged ID won't match the UUID directly when you switch.